**People in my Claude Enterprise org switch to a heavier model once and then every new chat stays on it. Is that a bug? Can I stop it?**

That's the default behavior: the model picker is sticky, so a new conversation starts on whichever model the member last used. To change it, open Organization settings > Models and turn on "Always start with the default model and effort level." Each new conversation will then begin on your organization's default model and default effort level (how much thinking Claude applies to a response). The switch doesn't lock anyone in, because members can still change both the model and the effort level within a conversation.